**Quoting nested JSON for an image on the command line is painful. Does `ant` take something more readable?**

Yes, the `ant` CLI reads a Claude Messages API request as YAML from a heredoc. For a file on disk, use `type: base64`, give the `media_type`, and put `@` before the path in `data`. That prefix auto-encodes a binary file as base64.

```bash
ant messages create <<'YAML'
model: claude-opus-5-6
max_tokens: 1024
messages:
  - role: user
    content:
      - type: image
        source:
          type: base64
          media_type: image/jpeg
          data: "@./vision-example.jpg"
      - type: text
        text: What is in the above image?
YAML
```

For a hosted image, keep the rest of the request and replace the `source` with the URL form:

```yaml
source:
  type: url
  url: https://platform.claude.com/docs/images/vision-example.jpg
```